**Audio device testing and settings access in the Zoom Video SDK for Linux**

Testing audio devices in the Linux Zoom Video SDK requires an `IZoomVideoSDKTestAudioDeviceHelper*`, and the method that returns it is written with an uppercase first letter: `GetAudioDeviceTestHelper()`. The neighbouring settings methods follow the lowercase pattern. Audio settings come from `getAudioSettingHelper()`, video settings from `getVideoSettingHelper()`, share settings from `getShareSettingHelper()`, and the network connection helper from `getNetworkConnectionHelper()`. `IZoomVideoSDK` declares all five.

```cpp
void settings(IZoomVideoSDK* sdk) {
    IZoomVideoSDKTestAudioDeviceHelper* test = sdk->GetAudioDeviceTestHelper();
    IZoomVideoSDKAudioSettingHelper* audio = sdk->getAudioSettingHelper();
}
```